# Worked example: marking earnings dates on a price chart

Figure 5 of the earnings-preview-beta report, a skill in S&P Global's partner-built plugin in anthropics/financial-services, shows one year of stock prices with earnings dates marked. The template's helper has the signature `createAnnotatedPriceChart(canvasId, labels, prices, earningsDates, ticker)`. Its sample call uses placeholder data, with the dates and prices shortened to two entries:

```html
<script>
try {
  createAnnotatedPriceChart('chart-price-annotated',
    ['2025-02-18','2025-02-19'],  // ... daily date labels for 1 year
    [170.5, 171.2],               // ... daily closing prices
    [
      { date: '2025-05-15', label: 'Q1 FY26', move: '+3.2%' },
      { date: '2025-08-15', label: 'Q2 FY26', move: '-1.8%' }
    ],
    'WMT'
  );
} catch(e) { console.error('Figure 5 error:', e); }
</script>
```

The daily closes are plotted as a line. Each `{ date, label, move }` object becomes a dashed vertical line at its date. For the first object, `move` does not begin with '-', so the line is green, the text reads "Q1 FY26 (+3.2%)", and the label sits at 'start'. The second object's `move` begins with '-', so its line is red, and its label sits at 'end' because positions alternate from one earnings date to the next.

The vertical lines depend on chartjs-plugin-annotation. Loaded from a CDN, it is available as a global and needs explicit registration with Chart.js, which the template's main script performs first:

```js
if (window['chartjs-plugin-annotation']) {
  Chart.register(window['chartjs-plugin-annotation']);
}
```

Figure 5 also has its own script tag and try/catch block, like every chart in the template. This arrangement keeps a syntax error in one chart from breaking the rest.